An existing category in the Python tool library of Anthropic's agent-sdk-workshop takes a new tool through two edits. The function goes into the `tools` list of that category's `create_sdk_mcp_server()` call, the Agent SDK function that groups tools into a server. The tool's full name goes into the category's name list in `TOOL_CATALOG`, the dict at the bottom of `tool_library.py`.

```python
knowledge_server = create_sdk_mcp_server(
    name="knowledge", version="1.0.0",
    tools=[search_knowledge_base, read_document, send_slack_message],
)

TOOL_CATALOG = {
    "knowledge": (
        knowledge_server,
        [
            "mcp__knowledge__search_knowledge_base",
            "mcp__knowledge__read_document",
            "mcp__knowledge__send_slack_message",
        ],
    ),
    ...
}
```